Setting up Claude Managed Agents raises two separate questions: how the agent is configured, and what sandbox its sessions use. Reusable, versioned agent configurations are defined through `POST /v1/agents` and `GET /v1/agents`, known as the Agents API. Sandbox templates for agent sessions are configured through `POST /v1/environments` and `GET /v1/environments`, known as the Environments API. On the Claude API, each of the two has beta status.